**Must I ship a Python runtime or a requirements file so Claude's sandbox can run scripts?**

You don't ship a runtime, because the container behind the Claude API code execution tool already has Python installed. A model such as `claude-opus-5-6` uses it in two moves: the file operations sub-tool writes the script, and a Bash command runs it.

A requirements file that expects downloads won't get you extra libraries, though. The container is cut off from the internet, so Claude has no way to fetch packages while it works. Whatever code it writes can rely only on the libraries that are pre-installed. Check that the libraries your task needs are among those before building a feature on them, and phrase the task so it can be solved with what is already there.